A treasury analyst looks after a company's token holdings. Each week he wants two things from the latest export: which positions are biggest or moved most, and what he personally has to follow up on. The tres-report-analyzer skill in the TRES Finance plugin for Claude Code keeps these apart in the findings format it gives Claude for TRES Finance XLSX reports. Notable items, the third part of the summary, are the largest transactions, the top holdings and the biggest movers, described in the skill as "things worth knowing". Action items, the fourth part, appear only if there are any, and they are specific things the user should investigate or fix. The analyst would read the notable items to see his top holdings and movers, and take the action items as his list of follow-up work.